**What does a Friday-evening recurring agent job look like in the Anthropic Python SDK? I learn best from a full call.**

Call `client.beta.deployments.create`, which creates a scheduled deployment in Claude Managed Agents (beta). Here `client` is your SDK client, and `agent` and `environment` are objects you created earlier.

```python
deployment = client.beta.deployments.create(
    name="Weekly compliance scan",
    agent=agent.id,
    environment_id=environment.id,
    initial_events=[
        {
            "type": "user.message",
            "content": [{"type": "text", "text": "Run the weekly compliance scan."}],
        },
    ],
    schedule={
        "type": "cron",
        "expression": "0 20 * * 5",
        "timezone": "America/New_York",
    },
)
```

The agent's ID goes in `agent`, while the environment's ID goes in `environment_id`. The `user.message` starts each session's work, and the schedule fires Fridays at 8:00 PM New York time. On Claude Platform on AWS, the agent also needs `execution_identity` set.